Priya runs sales at a small logistics software firm. People from other businesses browse her website every week, and she wants to move from "someone looked" to "someone we are talking to" without juggling several tools.

The Leadfeeder plugin, listed on the Claude marketplace, is built for that job. It turns the companies visiting a website into sales pipeline without leaving Claude. Through the plugin, Priya can ask Claude to do five things: identify high-intent accounts, research buyers, find the right contacts, personalise outreach, and add companies to her lists. Those steps run from spotting a promising visitor to saving it for follow-up. She starts with the listing's "Add to Claude" button, installs the plugin, and signs in with her own Leadfeeder account.